The Cyber Verification Program is one of the verification programs that Anthropic runs, and being verified through such a program is the condition for using Claude Mythos 5. An organization without verification cannot use the model. The Cyber Verification Program is an example, not the whole list, so a request for access to Claude Mythos 5 goes to whichever program covers the organization's use case.